`from anthropic import AnthropicGoogleCloud` is the Python import for code that targets Claude Models on Google Cloud (Anthropic managed), the Claude API run by Anthropic and reached through a Google Cloud project. The class stands in for `AnthropicVertex`, the client of Claude Models on Google Cloud (Google managed). Its constructor is called without arguments, because the client picks up the project and workspace ID from environment variables. Set those variables before the code runs.

```python
from anthropic import AnthropicGoogleCloud

client = AnthropicGoogleCloud()
```